`claude-haiku-5-5` is the Claude API model ID for Claude Haiku 5.5, the current and default Haiku model. It is used for "haiku" with no version and for "haiku 5.5". Requests for a "fast" or "cheap" Claude model map to it as well, along with attribute phrasings such as "newest haiku" and "latest haiku".